The string shorthand for the `agent` parameter in Claude Managed Agents passes only an agent's ID when a session is created. The session then uses the agent's latest version as of creation time. In the Python SDK, where the call lives under `client.beta`, it looks like this:

```python
session = client.beta.sessions.create(
    agent=agent.id,
    environment_id=environment_id,
)
```

Here `agent` is a previously created agent, and `environment_id` identifies the environment, the template for provisioning the container where tools execute.